**Environment files for `ant apply` (`environments/cloud.yaml`)**

An environment file describes one Managed Agents environment for `ant apply`, the command in Anthropic's `ant` CLI (2.18.0 or later) that syncs resources from a repo. The file is YAML, and its content is the environment create body. This one names the environment and configures a cloud type with limited networking that allows package managers:

```yaml
# environments/cloud.yaml
name: summarizer-env
config: {type: cloud, networking: {type: limited, allow_package_managers: true}}
```